**Q: The mean on my custom Claude hillclimb page doesn't match `report.html`. I averaged every row in `results.jsonl`. What's wrong?**

The hillclimb report builder averages in two stages. It first takes a mean for each case, using only that case's reps (repeated attempts) whose status is ok. It then takes the mean of those per-case values across cases. Copy that method and your page will agree with `report.html`.

Pooling rows gives a different answer when cases have unequal numbers of ok reps. Suppose case A has ok scores 1, 1 and 1, and case B has a single ok score of 0. Pooling yields 0.75, while the builder's method yields (1 + 0) / 2 = 0.5. Report errored and truncated attempts as counts next to the means, never inside them.